Reading and acting put different demands on your application. When Claude only has to read a page you can direct it to, or track down sources online, the Claude API can do the work itself through two server tools, web fetch and web search, leaving you with no browser to maintain. Clicking and otherwise acting on pages is another matter, as are pages whose content is built with JavaScript. Those tasks point to the browser use tool, declared as `browser_toolset_20260801`, where your application runs the browser.